Data Integrity Rule 8 of the S&P Global tear-sheet skill, part of a partner-built plugin in Anthropic's anthropics/financial-services repository, fixes the denominator for segment percentages. To compute "% of Total" in a segment table, Claude divides each segment's revenue by consolidated total revenue as reported on the income statement, not by the sum of segment revenues. The skill explains that the sum of segments often exceeds consolidated revenue due to intersegment eliminations.